**`query()` with a plugin skill in the TypeScript Agent SDK**

The `query` function from `@anthropic-ai/claude-agent-sdk` runs a plugin skill when its `prompt` is the namespaced skill name and its `options.plugins` array points to the plugin's local directory. Messages are consumed with `for await`. When `message.type` equals `"assistant"`, Claude's reply is in `message.message.content`. The `type` of each plugin entry must be `"local"`.

```typescript
import { query } from "@anthropic-ai/claude-agent-sdk";

for await (const message of query({
  prompt: "/my-plugin:greet",
  options: {
    plugins: [{ type: "local", path: "./my-plugin" }]
  }
})) {
  if (message.type === "assistant") {
    console.log(message.message.content);
  }
}
```